**Briefing in Questions: CarGurus in the Claude Marketplace**

*What is it?*
CarGurus is a plugin that appears in the Claude marketplace under the tagline "Find, buy, and research cars." Users tell it in plain language what sort of car they want, and it helps them find the right one.

*Does it cover only used cars?*
No. The listing speaks of finding "the right new or used car," so both categories are included.

*What can a user see for the cars that match?*
Four kinds of information accompany matching listings, which users are able to explore. These are dealer details, safety information, full vehicle specifications and high-quality photos.

*At which stage of shopping is it meant to be used?*
The CarGurus listing mentions two situations. In one, the user is comparing options. In the other, the user is narrowing down to a shortlist. The listing's claim is that the app is helpful in both, by turning real-world needs into confident car-buying decisions. That statement is the listing's own description of the app.

*Which tools does the plugin provide?*
There are two, and their names differ only in the final word:

- `vehicle-listing-search`
- `vehicle-listing-detail`

*Where is it found, and how is it added?*
The plugin's page is at claude.com/marketplace/plugins/cargurus. It has an "Add to Claude" link, which opens in a new tab.